**Q: Everyone says to begin on Opus, but my company's Claude account opens on Sonnet. Should I be switching it every time?**

No, stay on Sonnet to begin with. Some Claude plans and organizations set Sonnet as the starting model, and if that is your default, the recommendation is to start there. When a result isn't good enough, check that your prompt and files gave Claude what it needed, then raise the effort level, the setting that signals how hard the model should work. Move to a more capable model only if the result still falls short at higher effort. Keep in mind that your admin can set which models appear in your menu.